Inference hooks are available only to Claude Enterprise organizations, and integrating with them means building a service of your own. That service is called an AI security server. It runs over HTTPS, and Anthropic is the caller. Each governed request produces a signed `POST` to the server that contains the conversation transcript, and the server answers with a verdict of either allow or deny. When file checks are on, file frames arrive at the server in the same manner.